# Briefing: AI-assisted agent generation in the plugin-dev toolkit

**What it is.** The plugin-dev plugin in anthropics/claude-plugins-official is a toolkit for developing Claude Code plugins. Its agent-development skill contains the AI-Assisted Agent Generation Template, a procedure in which a developer describes an agent, Claude returns a JSON configuration, and the developer turns that JSON into an agent file.

**Why use it.** The template makes four claims for the method. It calls generation comprehensive because Claude includes edge cases and quality checks, and consistent because it follows proven patterns. It calls generation fast, taking seconds compared with manual writing, and complete, since it provides a full system prompt structure.

**What the developer supplies.** The input is a written request, and the template has four tips for it: be specific, include triggering preferences, mention project context and define output expectations. To illustrate specificity, it labels "I need an agent that helps with code" as vague. Its specific counterpart asks for an agent that reviews pull requests for type safety issues in TypeScript and lists the checks: proper type annotations, avoiding 'any', and ensuring correct generic usage.

**What a result looks like.** The template's documentation example starts from this request:

```
Build an agent that writes and updates API documentation. It should analyze code and generate clear, comprehensive docs.
```

The outcome is an agent file whose identifier is `api-docs-writer`. Its trigger description is written as prose, and its body has a "When to invoke" section that covers two situations: proactive doc generation after new API surface, and explicit requests for docs.